"No GPU detected" is an scvi-tools issue whose cause, per the troubleshooting guide in Anthropic's bio-research plugin, is either that CUDA is not installed or that versions do not match. The guide diagnoses it from Python by printing whether CUDA is available, the PyTorch version and the CUDA version, and then checks the system's CUDA from the shell.

```python
import torch
print(f"CUDA available: {torch.cuda.is_available()}")
print(f"PyTorch version: {torch.__version__}")
print(f"CUDA version: {torch.version.cuda}")
```

```bash
nvidia-smi
nvcc --version
```